Calling out thinking tags by name is a weaker way to keep them out of Claude Opus 5's replies than a general ban on internal or system XML tags. That general rule works as one of three parts of a prompt for integrations that have to run with thinking disabled. The other two give the model permission to say a brief sentence before a tool call, and the option of stating that no tool fits the request instead of guessing. Together they form one combined instruction that mitigates both tag leakage and tool calls written as text.